The Tunnels API, served by the Claude API under `/v1/tunnels`, is in research preview. Two conditions apply to it. First, it requires this beta header on requests:

```
anthropic-beta: mcp-tunnels-2026-06-22
```

Second, it may change without a deprecation period, so code written against it today is not promised a transition phase before behavior shifts. Both conditions cover endpoints such as Get Tunnel Certificate, which fetches a tunnel's CA certificate by ID.